**Four mistaken assumptions about types in the Anthropic Ruby SDK**

**"Sorbet support means that the gem needs `sorbet-runtime`."** It has no such dependency. The SDK's support for the Sorbet type checker comes as comprehensive RBI definitions, the files that describe types to Sorbet. Typesafe parameters come from classes like `Anthropic::MessageParam.new(role: "user", content: "Hello, Claude")`. The hash `{role: "user", content: "Hello, Claude"}` is accepted too, without the type safety.

**"Enum constants are `T::Enum` objects."** Without `sorbet-runtime`, the library cannot offer those. Its constants are "tagged symbols": primitives whenever the program runs, with a more specific type for the checker.

```ruby
# :auto
puts(Anthropic::MessageCreateParams::ServiceTier::AUTO)

# Revealed type: `T.all(Anthropic::MessageCreateParams::ServiceTier, Symbol)`
T.reveal_type(Anthropic::MessageCreateParams::ServiceTier::AUTO)
```

**"Only the constant is allowed."** Enum parameters have a "relaxed" type that also permits the literal value. One call can use `service_tier: :auto` and `model: :"claude-opus-5-6"`, while another uses constants, which preserve the tagged type information:

```ruby
anthropic = Anthropic::Client.new
anthropic.messages.create(
  max_tokens: 1024,
  messages: [Anthropic::MessageParam.new(role: "user", content: "Hello, Claude")],
  model: Anthropic::Model::CLAUDE_OPUS_5_6,
  service_tier: Anthropic::MessageCreateParams::ServiceTier::AUTO
)
```

**"Typed objects are awkward to compare or serialize."** Parameter and response classes inherit conveniences from `Anthropic::Internal::Type::BaseModel`. The `==` operator tests structural equivalence, so responses from two API calls compare as equal when their values match. For conversion there are helpers such as `#to_h`, `#deep_to_h`, `#to_json` and `#to_yaml`, and both instances and classes can be pretty-printed.